When a Claude artifact shows no way to become a desktop app, there are three things to check. Claude Desktop may need updating (Windows: ☰ > Help > Check for Updates; macOS: Claude > Check for Updates), a Team or Enterprise owner can say whether the beta feature is on, and the artifact may be a type that can't be installed. Normally the option appears in the main window on right-click or in the title menu, otherwise under Details, and also under Share. An artifact can add an install button on request. Every route needs confirmation. The menu item reads "Install as app," followed by "Install."